**Seeing every Claude batch in a Workspace**

Going through all the Message Batches in a Workspace, for example to recover a batch's `id`, takes no hand-written pagination code in Python. The Message Batches API serves the list in pages, and the Python SDK requests further pages by itself while a `for` loop runs. The call that does this is `client.messages.batches.list`, which uses the list endpoint and is shown here with `limit=20`:

```python
import anthropic

client = anthropic.Anthropic()

for message_batch in client.messages.batches.list(limit=20):
    print(message_batch.id, message_batch.processing_status)
```